To pre-allow an IPv6 address for sandboxed commands in Claude Code, wrap the address in brackets. Brackets alone, as in `"[::1]"`, open all ports on it. Adding a colon and a number after the bracket, as in `"[::1]:443"`, narrows access to that single port. Such entries go in the `sandbox.network.allowedDomains` array, and the bracketed spelling carries over to the `deniedDomains` list as well.